The `send_to_user` tool, which displays an agent's message to the user without ending the turn, belongs in a Claude Fable 5 agent whenever the user experience depends on delivering content or direct user interactions verbatim mid-task. Not every agent needs it. Where the agent only narrates routine progress, the summaries that Claude Fable 5 writes are typically adequate.